**Continuous endpoints in the clinical-trial-protocol skill's sample size text**

Anthropic's clinical-trial-protocol skill lists what protocol Section 9.2, Sample Size Determination, must state for a continuous primary endpoint, such as mean change from baseline in systolic blood pressure at 6 months. The items are the expected mean difference between groups, with 2-3 similar trials cited; the common standard deviation; the test, either a two-sample t-test or ANCOVA (analysis of covariance) adjusting for baseline; two-sided alpha, typically 0.05; power, typically 80%; the allocation ratio, 1:1 unless another is specified; and the sample size per arm and in total.